Thousands of Claude API requests can share one cached copy of a tool list, provided the list holds still. An agent whose many tool definitions stay the same from request to request can cache them a single time and reuse that cached prefix afterward. The saving is in the price paid on subsequent requests, and the count of tokens in context does not drop. Stability of the definitions is what makes a large, fixed tool list a match for prompt caching.